**Piping output or using variables when Claude Desktop creates a machine**

Suppose your provisioning step pipes one program into another, expands a variable, or passes a quoted argument. Wrap that logic in a file and have Claude Desktop run the file. Windows computers need a `.cmd` or `.bat` file, and Desktop hands it to `cmd.exe`. Computers on macOS or Linux need a script that is executable and whose first line is a shebang, meaning a line that begins with `#!`. The file's absolute path then goes in `command`, the field of an `sshHostCommands` entry that names what Desktop runs to create a remote machine.